**Responsibility map: which part of a self-hosted setup does each job**

In self-hosted environments of Claude Managed Agents (beta on the Claude API and Claude Platform on AWS, header `managed-agents-2026-04-01`), some jobs are done by the Python, TypeScript and Go SDK helpers, and others fall to your code. A work item is the queue entry that a worker claims to serve a session.

| Job | Setup | Owner |
| --- | --- | --- |
| Post the item's stop signal | Loop body finishes the work itself | The work poller, through `auto_stop`, which defaults to `true` (Python: `True`) |
| Post the item's stop signal | Loop calls `handle_item()` (TypeScript: `handleItem()`; Go: `HandleItem()`) | `handle_item()`, so turn `auto_stop` off |
| Post the item's stop signal | Loop launches a sandbox and moves on | The worker inside the sandbox, when the session's work ends, so turn `auto_stop` off |
| Build the tool list | Session tool runner | Your code |
| Add memory store directories to the path policy | `EnvironmentWorker` | The worker |

For the sandbox row, both `ant beta:worker run` and `handle_item()` already post the stop. Turning `auto_stop` (TypeScript: `autoStop`; Go: `AutoStop`) off means `False` in Python, `false` in TypeScript and `param.NewOpt(false)` in Go.

With the session tool runner, `client.beta.sessions.events.tool_runner()` (TypeScript: `client.beta.sessions.events.toolRunner()`; Go: `client.Beta.Sessions.Events.NewToolRunner()`), you set up the `AgentToolContext`, the execution context for tool calls, and hand over the list as `tools` (Go: `Tools`). The runner shares the `max_concurrent_calls` option (TypeScript: `maxConcurrentCalls`; Go: `MaxConcurrentCalls`) with `EnvironmentWorker`.

`EnvironmentWorker` puts memory store directories into `allowed_roots` (TypeScript: `allowedRoots`; Go: `AllowedRoots`). Stores attached with `access: "read_only"` also land in `read_only_roots` (TypeScript: `readOnlyRoots`; Go: `ReadOnlyRoots`). The file tools obey that policy, and `bash` is outside it.